Dae-won's routing script expects a bare category name, but once he asked Claude to explain its thinking, the replies arrived as paragraphs with the label buried near the end. His regular expressions keep breaking.

The Claude Cookbook classification guide handles this with a fixed reply format and a stop sequence, a string at which generation ends. The prompt requests `<response><scratchpad>...</scratchpad><category>Label</category>`. In the Anthropic Python SDK, `client.messages.create` is called with `stop_sequences=["</category>"]`, so the output ends right after the label. The code then joins the text blocks and keeps whatever follows the last `<category>` tag:

```python
response = client.messages.create(
    messages=[{"role": "user", "content": prompt}],
    stop_sequences=["</category>"],
    max_tokens=4096,
    model="claude-haiku-5-5",
)
text = "".join(b.text for b in response.content if b.type == "text")
label = text.split("<category>")[-1].strip()
```

The scratchpad reasoning is discarded by the split, and Dae-won's script receives only the category name.